Should a two-person team behind a workout-coaching app build an admin page just to look up agent runs and clean out old ones? On Claude Managed Agents, usually not. Listing sessions (paginated), fetching one by ID, updating, archiving and deleting are operations and inspection calls, typically made from a terminal rather than from application code. The `ant` CLI covers the team's routine:

```sh
ant beta:sessions list --transform '{id,title,status,created_at}' --format jsonl
ant beta:sessions retrieve --session-id "$SID"
ant beta:sessions archive  --session-id "$SID"
ant beta:sessions delete   --session-id "$SID"
```

The `list` command narrows each session to its ID, title, status and creation time. The other three act on the single session named by `--session-id`. Care is needed with the last two: archiving makes the session read-only and is not reversible, and deleting permanently removes the session, event history, container and checkpoints.